**Q: I'm finished with a memory store in my Python project. Is deleting it the only choice the Anthropic SDK gives me?**

There are two choices. The beta resource `client.beta.memory_stores` in the Anthropic Python SDK has both a delete method and an archive method. Calling `delete(memory_store_id)` sends DELETE /v1/memory_stores/{memory_store_id} and returns a `BetaManagedAgentsDeletedMemoryStore`. Calling `archive(memory_store_id)` sends POST /v1/memory_stores/{memory_store_id}/archive and returns a `BetaManagedAgentsMemoryStore`. The store's ID is the only argument to either one. Because the return types differ, code that handles the result should expect the type that matches the method it called.

```python
# client is your Anthropic Python SDK client

# Option 1
archived = client.beta.memory_stores.archive(memory_store_id)

# Option 2
deleted = client.beta.memory_stores.delete(memory_store_id)
```